# Decision Guide: Choosing a DM Policy for the Claude Code Discord Plugin

Anthropic's claude-plugins-official repository includes a Discord plugin that connects a bot to Claude Code by way of an MCP server. Its `dmPolicy` setting determines what happens to DMs from senders who are not on the allowlist, and `/discord:access policy <value>` changes it.

**Where is the bot installed?** Discord allows DMs only between accounts with a server in common. A bot placed in a single private server is reachable only by that server's members. A bot placed in a public community can be messaged by every member there.

**Are people still being added?** Keep the default, `pairing`. Unknown senders get a code in reply, their message is dropped, and the owner approves with `/discord:access pair <code>`.

**Is the list complete, or would pairing replies attract spam?** Use `allowlist`, which discards DMs from unlisted senders silently and sends no reply.

```
/discord:access policy allowlist
```

**Should the bot accept nothing at all?** Choose `disabled`. Its reach is wider than the other two values: it drops everything, including messages from allowlisted users and from guild channels (channels inside a server).

**Should the configuration stay fixed while the server runs?** Set the environment variable `DISCORD_ACCESS_MODE=static`, which pins the config to whatever was on disk at boot. The cost is that pairing is unavailable in static mode, because pairing requires writes at runtime. Outside static mode, the server re-reads `~/.claude/channels/discord/access.json` on each inbound message.